Whether a developer has to think about headers when fetching Claude usage and cost reports depends on the client. The SDK and the `ant` CLI attach the two required headers automatically. A hand-built HTTP call must add them itself on each request. One is `anthropic-version`. The other opts in to the beta of the Usage and Cost Analytics API and reads exactly as follows:

```text
anthropic-beta: analytics-usage-cost-2026-08-24
```